The OpenTelemetry form for Cowork sits under **Monitoring** in the admin console's Data and privacy settings, at https://claude.ai/admin-settings/data-privacy-controls. It applies to Cowork sessions only. A collector entered in that form receives nothing from the Claude Code terminal CLI, and the Code tab of the Claude Desktop app doesn't export to it either.